# How to pull booking details from a guest's message with the Claude PHP SDK

A restaurant site receives free-text reservation requests and wants each one as a PHP object. JSON outputs, the structured outputs feature that makes Claude's reply follow a JSON schema, cover this case, and the PHP SDK can build the schema from a class.

**Step 1: describe the result.** Write a class with PHP 8 typed properties. Two additions are required: it implements the interface `Anthropic\Lib\Contracts\StructuredOutputModel`, and it uses the trait `Anthropic\Lib\Concerns\StructuredOutputModelTrait`. The SDK reads the property types, derives a JSON schema from them and transforms that schema.

```php
use Anthropic\Lib\Concerns\StructuredOutputModelTrait;
use Anthropic\Lib\Contracts\StructuredOutputModel;

class Booking implements StructuredOutputModel
{
    use StructuredOutputModelTrait;

    public string $guest_name;
    public string $requested_time;
    public bool $outdoor_seating;
}
```

**Step 2: send the class name.** The ordinary `create()` method takes it under the `format` key of `outputConfig`.

```php
$client = new Client();

$message = $client->messages->create(
    maxTokens: 1024,
    messages: [
        [
            'role' => 'user',
            'content' => 'Extract the booking details: Priya Nair would like a table on the terrace on Friday at 7pm.',
        ],
    ],
    model: 'claude-opus-5-6',
    outputConfig: ['format' => Booking::class],
);
```

**Step 3: check before reading.** A successful parse makes `$message->parsedOutput()` return a `Booking`. A failed one makes it return `null` or an error array, and neither has a `guest_name` property. An `instanceof` test separates success from both kinds of failure in one condition.

```php
$booking = $message->parsedOutput();
if ($booking instanceof Booking) {
    echo $booking->guest_name;
}
```

A test for `null` alone is not enough here, because an error array would pass it.